**Watching or stopping one subagent**

To stop one subagent's thread in a Claude Managed Agents multi-agent session, a client sends a `user.interrupt` event that includes the `session_thread_id`. To follow that thread in detail, it opens `/v1/sessions/:id/threads/:tid/stream`. The per-thread endpoint is useful because the stream at session level is condensed, showing when subagents begin and finish along with any blocking events. That session-level stream is known as the primary thread.